A school's scheduling app exposes a function to its agent, named `do_update` and described as "Handles classes." The developer now wants the server to judge each call before the app moves a lesson, and asks what that judgment has to go on.

In Claude Managed Agents (beta), a function that the application runs itself is a custom tool. With `"permission_policy": {"type": "auto"}` in its definition, the server determines whether to allow each call, deny it or ask for approval. For a custom tool, the server relies on the tool's name and description, so the description should state what the tool changes.

A good model is a tool named `add_ticket_note`, described as "Add an internal note to one support ticket and return the note ID." The school could likewise use `move_lesson` with "Move one lesson to a new room and time, and return the updated booking."